Seventy-five formulas, from 3 tables × 25 cells, is the typical count for the sensitivity analysis in a Discounted Cash Flow (DCF) workbook built under Anthropic's rules. Each one must redo the entire DCF for its own pair of assumptions; a linear approximation, a placeholder or a manual step does not qualify. The formulas are to be generated with openpyxl loops in Python or with Office JS loops. The rule comes from the dcf-model skill in Anthropic's financial-services repository.